**`None`, `nil` or `Optional.empty()` in place of an EFS status**

A Ruby integration that reads `nil`, a Java one that reads `Optional.empty()`, and Python or Rust code that reads `None` all see the same thing: a `null` Enterprise Frontier Safeguards (EFS) status. Either the customer has not been marked as eligible, or the organization has not been set up for programs. The value lives on the customer's user profile in `programs.efs`, spelled `Programs.Efs` for C# and Go.